While tidying a folder of old shoot notes with Claude Cowork in Claude Desktop, a photographer named Rui sees a request from Claude to permanently delete one duplicate file. It's only one file, so his cursor drifts toward **Allow**.

That click grants more than the request suggests. When Cowork works in a folder on the computer, Claude can ask to permanently delete files, and clicking Allow gives permission for the whole folder for the rest of the session. The permission includes files other than the one Claude names. Deletion is also final, because deleted files can't be restored. So the question for Rui is whether he accepts permanent deletion anywhere in that folder until the session ends, and he should check what else the folder holds before he answers.